**Once I've fetched a token and joined, does the Zoom plugin's iOS Video SDK pattern let me forget about the token?**

It doesn't. The notes to the iOS Session Join Pattern, part of the Zoom plugin for Claude in anthropics/knowledge-work-plugins, say: "Keep token expiry handling (refresh/rejoin) explicit." A Zoom Video SDK iOS app should therefore spell out what it does when a token expires, meaning how it refreshes the token and rejoins the session. The example function fetches a token once:

```swift
let token = try await tokenClient.fetchVideoToken(sessionName: sessionName, userName: userName)
```

It passes that token to `videoSDK.joinSession` and contains no refresh or rejoin code, so you write that handling yourself.